**Q: Our users are on Macs, so I assume I pick the iOS / macOS card when adding the browser sign-in redirect URI for Claude Desktop's local Microsoft 365 connector?**

Pick the **Mobile and desktop applications** card instead, which is the Windows, UWP, and Console card. For the local Microsoft 365 connector in Claude Desktop on 3P, open the Microsoft Entra app's **Authentication** page, go to the **Redirect URI configuration** tab, and select **Add redirect URI** (**+ Add a platform** on older portal versions). Choose that card, leave the suggested redirect URIs unchecked, enter `http://localhost` in the **Custom redirect URIs** box, and select **Configure**.

During browser sign-in, Microsoft Entra redirects to a listener on the device itself, so the response never leaves the machine.